An analyst starting coverage of a company whose rivals have often been bought out asks whether past takeovers belong in the report, and how to show them. Anthropic's initiating-coverage report template (equity-research plugin, anthropics/financial-services repository) has a Precedent Transactions part marked "[If Applicable]", so it appears only when relevant. When it does, the table looks like this:

```
Date        Target       Acquirer      Deal      EV/Rev   EV/EBITDA  Premium
                                      Value($B)
[MM/YYYY]   [Company A]  [Buyer A]    X.X       X.Xx     XX.X       XX%
────────────────────────────────────────────────────────────────────
Median                                          X.Xx     XX.X       XX%
```

Each deal gets a month and year, target, acquirer, deal value in billions of dollars, EV/Revenue, EV/EBITDA and premium. The median row covers the two multiples and the premium, leaving deal value blank. A "Control Premium Analysis" follows, discussing the premiums typical in the industry.